**The `global.` and `us.` prefixes in Bedrock examples**

A prefix of `global.`, or a regional one like `us.`, marks an inference-profile model ID, and that is the kind of ID that a Bedrock example is supposed to show. More generally, sample programs name a model that is current, either by its ID or through the constant generated for it. Both points are shared rules for examples in Anthropic's Claude SDKs.